Volunteer rosters reach a community theater's scheduling tool as plain-text files on disk. The developer pipes them straight from a read stream into an upload and later finds they were sent as generic binary data.

The Anthropic TypeScript SDK takes an upload's content type from what it is given. A `File` or `fetch` `Response` passed directly goes out with the type it already carries. Anything with no type, a stream included, is sent as `application/octet-stream`. To pick the type, set `type` in `toFile()` or in `new File()`:

```typescript
import fs from "node:fs";
import Anthropic, { toFile } from "@anthropic-ai/sdk";

const client = new Anthropic();

await client.files.upload({
  file: await toFile(fs.createReadStream("/path/to/file"), undefined, { type: "text/plain" })
});

await client.files.upload({
  file: new File(["Usher: Sam"], "roster.txt", { type: "text/plain" })
});
```

Both of these uploads are labeled `text/plain`.